An investor who was shown a demo of an unreleased genealogy app tries logging in with her own Claude account and emails that it didn't work. The developer finds an error on the app's side and starts hunting for a bug in the login code.

This is expected behavior for Sign in with Claude (beta) while the OAuth app is in testing. A person missing from the **Test users** list sees a message that the app is in testing. If that person then returns to your app, it receives `access_denied`.

To let her in, open the app's **Settings** tab in the Claude Console, enter her Claude account email under **Test users**, click **Add**, and click **Save changes**. The list is limited to 10 people. Opening sign-in to any Claude user means publishing the app.